To report back after browsing, a ski-conditions app glues everything its browser did into one paragraph and sends it to Claude as ordinary chat text. The request fails.

Claude's browser use tool (`browser_toolset_20260801`) expects structured answers. The application sends a new `user` message containing one `tool_result` per call. Each result sets `tool_use_id` to the `id` of the `tool_use` block it answers and echoes that block's `toolset_name`, which is `"browser"`. A call left without a result makes the API reject the request. For a turn with a `left_click` and a `type` call:

```json
{
  "role": "user",
  "content": [
    {
      "type": "tool_result",
      "tool_use_id": "toolu_01D7FLrfh4GYq7yT1ULFeyMV",
      "toolset_name": "browser",
      "content": "Clicked element ref_3."
    },
    {
      "type": "tool_result",
      "tool_use_id": "toolu_01Ez4kLb1nQ2vXo8sJ9pWm3c",
      "toolset_name": "browser",
      "content": "typed: snow report"
    }
  ]
}
```